**`api.anthropic.com` and the tunnel edge as outbound destinations**

`api.anthropic.com` must be reachable on 443 TCP from any host that runs MCP tunnels, a Claude Platform research preview, with Docker Compose. The second outbound destination is the tunnel edge, which needs port 7844 open for TCP and for UDP. Beyond those firewall rules, the host has to have Docker and Docker Compose installed. It must also reach at least one running MCP server at the addresses configured under `routes` in the proxy configuration.